A technical writer named Owen uses a Claude Code mod, a plugin with its own pane, to tally the pages he has edited. Twice the tally vanished in Anthropic-hosted cloud sessions: once in a brand-new session, and once in an older session that he reopened. He suspects the save code.

The save code can be correct and the values still missing. The mod saves to `$.store`, its key-value store, and in an Anthropic-hosted cloud environment Claude Code keeps that store on the session's VM. Two cases follow:

- A new cloud session begins without the values that earlier local or cloud sessions saved.
- A session reopened after its VM was reclaimed runs on a fresh VM, without the values that it saved itself.

In both cases `$.store.get` resolves to `undefined`, so the mod's JavaScript needs a default for each read:

```javascript
const pages = (await $.store.get('pages')) ?? 0
```